Noor left a Claude Code session running on her home computer and is steering it from her phone in a waiting room. Approval requests keep arriving, and she would like to switch them all off from where she sits.

She is using Remote Control, in which the session runs on her local machine and she operates it from claude.ai/code or the Claude mobile app. For a session she started herself, the app offers four permission modes, which determine what Claude does without asking: Manual, Accept edits, Plan, and Auto. Bypass permissions can't be selected from the app.

Noor can still cut the interruptions. Accept edits stops the prompts for file edits inside her working directory. Auto has a classifier model review actions in her place, but she can use it only if the session meets the auto mode availability requirements.